Why would organization-management code stop finding a value it always read, when nobody edited it and the API raised no error? One likely cause is an upgrade. Newer Anthropic SDK and `ant` CLI releases default to a later API version, on which some Admin API and Claude Enterprise responses drop their old fields silently. Waiting for an error message won't reveal the problem. Check each field the code reads and switch to its successor, for example `display_name` where an RBAC role's `name` was read. The version responsible is `2026-10-21`.